`size_bytes` and `md5` on a Claude Enterprise file in the Compliance API describe the content that claude.ai stored, which can differ from what the user uploaded. The file name, the `mime_type` field, and the download's `Content-Type` header can still name the uploaded document's format, even when the document was stored as extracted text. Determine the real format by inspecting the returned bytes.